An old published link to something Claude built in a chat will still open, and the artifact behind it still runs. This holds for Claude artifacts made in a chat prior to September 16, 2026. If you want to share such an artifact or unpublish it, the Help Center describes the steps.